```sh
ant auth login --profile admin --admin --base-url https://api.anthropic.com
```

This command of `ant`, Anthropic's CLI for the Claude API, needs version 1.39.0 or later. Its `--admin` flag appends the privileged OAuth scope `org:admin` to whatever scopes the login would already request, so other commands continue to work on the profile. The exception is a profile that already stores `org:admin` alone. The `--base-url https://api.anthropic.com` part stops the login from going through a proxy or gateway that `ANTHROPIC_BASE_URL` names.